So that the remaining drawbacks of a subagent-as-tool setup get another look later, for example at the next model upgrade, they are put in writing when the change is made. The list covers what the conversion from handoff to tool leaves unsolved, such as summaries that lose detail and the latency added by each nested model loop. Step 4 of the skill in Anthropic's single-agent-loop-kit directs that these items go into `PLAN.md`.